**Claude Duet's working notes and legacy memory**

Claude Duet's working notes are not part of the saved memory that a user of the legacy Claude memory experience sees in Settings. They don't appear under "Open" or "Manage" in Settings > Your Claude, or under "View and manage memory" in Settings > Capabilities in the older layout. To remove the notes, the user deletes their Claude Duet data. Legacy memory accounts show Memory in Settings > Capabilities or a Generate memory from chat history setting.